Before any request can reach the new model, a team moving Messages API code to Claude Opus 5.6 has to settle where the model runs for them. A Microsoft Foundry team needs a deployment hosted on Anthropic, while an Amazon Bedrock team verifies two values, the endpoint and the regional prefix. Everyone, from any starting model, confirms that their platform offers Claude Opus 5.6 and only then updates the SDKs, frameworks, and gateways that must know the name. The ID those layers have to recognize is `claude-opus-5-6`.